**Review notes on a teammate's Claude Code session**

*Task under review: a redesigned signup form for a web app, built with Claude Code.*

**Note 1: the plan was approved despite doubts.** You mentioned disliking the proposed layout when Claude presented its plan in plan mode, the mode where it explores without editing files. That was the time to ask for a revision of that specific area. Reviewing the plan against your criteria is the best place to course-correct, since nothing has been coded at that point. You ended up reworking finished code.

**Note 2: the plan never defined success.** Claude has to know what "correct" looks like in order to be confident in what it produces. Spell the criteria out when writing the plan. For this form, that could have been a line such as "an empty email field shows an error message, and a valid submission reaches the confirmation screen."

**Note 3: you relayed every browser check by hand.** A lot of that back and forth goes away when Claude has tools that help it reach its goal. Since this is a web UI, the Claude in Chrome extension applies. With it installed, Claude Code can control a browser tab and test the form directly.

**Note 4: the only review came from the agent that wrote the code.** Testing the changes yourself was the right move. Before committing, also run a subagent code reviewer. The main agent might be biased by the session it has just been through, while a subagent looks at the codebase fresh.